**Extracting a token only when one can exist**

Length limits, the server timeout and `pause_turn` are the stops where the Claude API can pause a turn, and even there a token may be missing. Python code handles both facts by narrowing on the stop type and then confirming availability:

```python
def find_token(paused):
    resumption = None
    if details := paused.stop_details:
        match details.type:
            case "max_tokens" | "server_timeout" | "pause_turn":
                resumption = details.resumption
    if resumption and resumption.type == "available":
        return resumption.token
    return None
```

Here `paused` is the SDK's final message, and a returned token goes into `resumption.token` on the next Resumable Messages (beta) request.